**Can I see individual pollutant levels with the Tomorrow.io Weather MCP App, or just an overall air quality reading?**

Individual levels are available through the Pollutant Breakdown widget. In the Tomorrow.io Weather MCP App, which is listed in the Claude marketplace, that widget shows detailed concentrations of six pollutants: PM2.5, PM10, O₃, NO₂, CO, and SO₂. It is separate from the app's Air Quality Index (AQI) widget, which shows current air quality alongside weather, and from Multi-Location Air Quality, which compares AQI across up to 6 locations. When the question is how much PM2.5 or NO₂ is in the air, Pollutant Breakdown is the widget that lists those concentrations.